A docketing clerk is handed a chronology that mentions a filing deadline and a limitations window. Before either reaches the calendar, she wants to know whether each was calculated from a cited rule, looked up, supplied by the lawyer or simply recalled.

The `/chronology` skill in Anthropic's litigation-legal plugin requires legal conclusions, deadlines and computed dates to carry one of these provenance tags:

- `[computed from: <rule cited with tag>]`
- `[model knowledge — verify]`
- `[user provided]`
- a research-connector tag, if the material was retrieved in the session

A statute-of-limitations window that has no tag defaults to `[model knowledge — verify]`. If the clerk finds an untagged limitations window, she treats it as model knowledge that still needs verification. Like every output of the plugin, the chronology is a draft for attorney review.